**Why cloning or pushing to GitLab fails in Claude Tag**

Claude may read a private GitLab project successfully and still be unable to clone it over HTTPS, and a push over HTTPS fails for every project, private or not. The cause is that the stored token covers GitLab API requests and not git, since Claude Tag's GitLab connector works through the API alone. When a cloned copy is needed in the session workspace, the route is a GitHub connection.